**Q: Apart from drafting long pieces, what else does Claude do inside Copy.ai?**

Anthropic's case study gives two further examples of how Copy.ai, a go-to-market AI platform, uses Claude. The first is brand voice adaptation, in which the platform relies on Claude to keep a brand's voice consistent across various content types and across different authors. The second is research and fact-checking, in which Claude helps gather relevant statistics and facts and incorporate them into a piece to substantiate its claims. Both examples come from the period when Copy.ai had incorporated the Claude 3 model family across most of its generative AI products.